Before a Ruby application runs a tool requested in a streamed Claude API response, it needs that tool's arguments whole and parsed. The fragments seen during streaming don't have to be stitched together by hand, since the Anthropic Ruby SDK's accumulated message, available once the stream ends, has the parsed form. Given a `stream` that `client.messages.stream` created with `tools:`, walk the message's `content`, keep blocks whose type equals the symbol `:tool_use`, and read `block.input`.

```ruby
message = stream.accumulated_message

message.content.each do |block|
  next unless block.type == :tool_use
  puts block.input
end
```